**Seeing the instructions Claude Fable 5 runs with in the Claude apps**

A developer building a recipe-planning assistant has been trying out ideas by chatting with Claude Fable 5 on claude.ai. She wants to know what standing instructions sit behind those conversations, and she has started asking the chat to describe them and pasting the answers into her notes.

She does not need to reconstruct them. Those standing instructions are called a system prompt, and the one that Claude Fable 5 uses on claude.ai and the Claude apps is published. It appears in the system prompts release notes of the Claude Platform documentation, in the entry for Claude Fable 5:

`https://platform.claude.com/docs/en/release-notes/system-prompts/overview#claude-fable-5`

Reading the published text gives her the prompt directly. Claude Fable 5, released June 9, 2026, is a legacy model, and its Claude API model ID is `claude-fable-5`.